**Two Ways Into Zoom: APIs and MCP**

Anthropic's knowledge-work-plugins repository on GitHub includes a partner-built Zoom plugin for Claude, which helps developers plan, build and debug Zoom integrations. The plugin's general skill contains a guide titled "APIs vs MCP Routing". Its purpose is to settle one question for any incoming request: whether it should go to Zoom APIs, to Zoom MCP, or to both. MCP (Model Context Protocol) is the interface through which an AI agent finds and calls tools.

The guide treats the two surfaces as complementary. Zoom APIs are the best fit for deterministic system integrations, and Zoom MCP is the best fit for AI-driven, tool-based workflows. An enterprise AI system that needs a stable automation core together with an adaptive AI layer is advised to use both.

A decision matrix turns this division into routes, each named after a skill in the plugin. When the primary requirement is deterministic automation, configuration, reporting, scheduled jobs, or strict retries and error handling, the route is `zoom-rest-api`. The reason given is that the REST API offers direct control over requests, retries and idempotency.

When the primary requirement is AI interaction, dynamic tool discovery, AI Companion workflows or external AI interoperability, the route is `zoom-mcp`. On this path the agent chooses tools contextually through MCP.

The third row of the matrix covers high-volume production automation that runs alongside AI assistant workflows. Such systems take both `zoom-rest-api` and `zoom-mcp`, with a specific division of labor: core actions stay in the APIs, while curated tool surfaces are exposed via MCP.